Claude Models on Google Cloud (Anthropic managed) is the Google Cloud option that lists OpenTelemetry tracing for Managed Agents, and it lists the Messages API as well. Its counterpart, Claude Models on Google Cloud (Google managed), has the Messages API as its sole OpenTelemetry entry. Every listed API is Available on all models. OpenTelemetry is a vendor-neutral standard that records a request as a trace made of spans, where a span is a single step like a model request.